A travel planner chatbot gives Claude a function for looking up the weather. The developer has been measuring only the user's question and wants a figure that also includes the function's definition.

Claude's token counting endpoint accepts client tools, the ones an app defines itself. In the Python SDK, `client.messages.count_tokens` takes a `tools` list next to `model` and `messages`, and each definition has a `name`, `description` and `input_schema`.

```python
import anthropic

client = anthropic.Anthropic()

response = client.messages.count_tokens(
    model="claude-opus-5-6",
    tools=[
        {
            "name": "get_weather",
            "description": "Get the current weather in a given location",
            "input_schema": {
                "type": "object",
                "properties": {
                    "location": {
                        "type": "string",
                        "description": "The city and state, e.g. San Francisco, CA",
                    }
                },
                "required": ["location"],
            },
        }
    ],
    messages=[{"role": "user", "content": "What's the weather like in San Francisco?"}],
)

print(response.json())
```

On `claude-opus-5-6` this request returns `{ "input_tokens": 403 }` for one tool and one short question.